**`client.messages.count_tokens(...)` as a cost check**

`client.messages.count_tokens(...)` in the Anthropic Python SDK measures a planned Claude API request. Give it the `model`, `messages` and `system` values that the real call will use, then read `input_tokens` from the returned object. That number is the size of the input, available ahead of the call to `client.messages.create(...)`, so cost can be judged first.

```python
count_response = client.messages.count_tokens(
    model="claude-opus-5-6",
    messages=messages,
    system=system
)
print(count_response.input_tokens)
```